A data journalist is wiring a filing search into an agent and has begun sketching a schema with fields for company, metric and year. She assumes the search tool must receive structured parameters and isn't sure what the agent will actually send.

The Claude Cookbook's LlamaIndex ReAct agent tutorial (March 2, 2024, Python, with Claude Opus 5.5 set as the LLM) shows something simpler. A `QueryEngineTool` wraps a retrieval engine over one document index, and the ReAct agent calls it with an Action Input, the arguments for that tool call. In the recorded runs, the Action Input had a single key, `input`, holding a plain-text question:

```
Action: lyft_10k
Action Input: {"input": "What was Lyft's revenue growth in dollars and percentage in 2021 compared to 2020?"}
```

The tool descriptions in `ToolMetadata` ask for this style: "Use a detailed plain text question as input to the tool." She can reuse that sentence in her own descriptions.